**Connecting Claude to an order-tracking API**

Consider a shop assistant built on the Claude Messages API that must report where a customer's parcel is. The answer lives in a separate tracking service, so Claude needs a way to reach an outside API. The developer can provide one by giving Claude a tool for that service while staying within the Messages API. Claude Platform's name for this feature is tool use.